When Claude stops partway through a Cowork task, the first question is whether Claude Desktop remained open from start to finish. Quitting the app can end the work, and so can the computer going to sleep. That sensitivity is characteristic of a local session in Claude Cowork (legacy setup, with separate **Chat** and **Cowork** options in the message box), as opposed to a cloud session. Keeping the app open and the machine awake until the task finishes avoids both causes.